**Troubleshooting background compaction on Claude Platform**

Background compaction is the beta form of on-demand compaction in which the summary request runs while the conversation continues, and the returned compaction block replaces the summarized messages afterward. In the Python snippets, `pending` is the `Future` for the compaction request.

**Unsure whether the beta is enabled correctly.** The header is `compact-2026-09-04`; Python code passes `betas=["compact-2026-09-04"]` to `client.beta.messages.create`. On Amazon Bedrock's `bedrock-runtime`, use the InvokeModel API and put the beta in the request body. The beta also covers the Claude API, Amazon Bedrock, Claude Platform on AWS, Claude Models on Google Cloud (Google managed) and Microsoft Foundry.

**Unsure whether the model qualifies.** The supported IDs are `claude-haiku-5-5`, `claude-sonnet-4-6`, `claude-sonnet-5`, `claude-sonnet-5-5`, `claude-sonnet-5-6`, `claude-opus-4-6`, `claude-opus-4-7`, `claude-opus-4-8`, `claude-opus-5`, `claude-opus-5-5`, `claude-opus-5-6`, `claude-mythos-preview`, `claude-mythos-5`, `claude-mythos-5-1`, `claude-mythos-5-2`, `claude-fable-5`, `claude-fable-5-1` and `claude-fable-5-2`. Not every platform offers every one of them.

**A finished summary sits unused for several turns.** Send the swapped history on the very first request after the block arrives, since this is what keeps thinking generated during the summary valid. Checking `pending.done()` at the start of every turn, and swapping before sending, achieves it.

**The saved conversation was never compacted.** The loop may have ended with the request still running. Call `pending.result()` after the loop to wait for the response, make the swap if its `stop_reason` is `"compaction"`, and only then save or continue.